`message_start`, the first event of a Claude Messages API stream, reports an `input_tokens` figure that can be lower than the one given at the end when web search is used. An example `claude-opus-5-6` stream shows the gap between the two `usage` objects:

| Event | `input_tokens` |
|---|---|
| `message_start` | 2679 |
| final `message_delta` | 10682 |

Both numbers belong to one request with the `web_search_20250305` tool, which asked about the weather in New York City.